Checking an agent's list of MCP servers by hand is a necessary step when you host its tools yourself. Look at two sources: the servers declared on the agent, and the ones your application sets for a session. The reason is that in Claude Managed Agents (beta), declared MCP servers are outside the control of the firewall that guards a self-hosted sandbox, however tight its rules are.